Suppose a coding agent sends one subagent to write a parser and freezes the delegating model until the parser comes back, even though other files need editing. With Claude Fable 5.1 in the delegating role, known as the lead agent, that forced stop is the thing to remove. Where a coding agent allows Claude Fable 5.1 to delegate, the guidance is that the lead not be made to stop and wait for each subagent. The approach is called letting the lead agent keep working while subagents run.